A crop-planning app asks Claude for season-long field schedules, and its developer wants to know which parts of a cut-off reply are whole and which part broke off midway. His current guess is "the last block is always the broken one".

Resumable Messages, in beta on the Claude API, removes the guess. When a response stops at `max_tokens` or at the server timeout, its output is divided between two fields:

- `content` has the complete blocks, and it is empty if no block completed.
- `incomplete_content` is a list that shows the incomplete block from its start, under a type such as `incomplete_text`.

The app has to accept an empty `incomplete_content` too. That happens when the response stops between blocks, and also when it stops inside a `redacted_thinking` block, which has no incomplete type.